# The board-minutes skill: purpose and scope

The board-minutes skill belongs to the corporate-legal plugin in Anthropic's claude-for-legal GitHub repository. The plugin's README describes it as a set of workflows for in-house corporate counsel and says that every output is a draft for attorney review, not a legal conclusion.

This skill drafts minutes for meetings of a board of directors or a board committee. It writes them in the user's house format, which is the company's own style of minutes as learned from seed minutes, the company's own examples. To produce a complete draft, it detects upcoming board and committee meetings from the calendar and asks for the agenda along with any slides or pre-read materials. Written consents in lieu of meetings are also within its scope.

Five phrases trigger the skill: "board minutes", "draft minutes", "upcoming board meeting", "committee minutes" and "written consent". Calendar detection of an upcoming board or committee event is a trigger as well.

The skill states its premise in one sentence: "Board minutes are a legal record." They need to be accurate and complete, and their format has to hold up under scrutiny. Three kinds of scrutiny are named as examples: a financing due diligence review, a regulatory inquiry and an M&A data room. The stated aim is that the user's time goes to reviewing and correcting, not to formatting and re-typing.

A house format has to be on record before drafting begins. If `~/.claude/plugins/config/claude-for-legal/corporate-legal/CLAUDE.md` contains no minutes format, the skill tells Claude to run the cold-start interview first and adds, "Do not proceed with a generic format." The interview, which writes the practice profile, runs with this command:

```
/corporate-legal:cold-start-interview
```